An agent for a gym chain can check class capacity and cancel memberships, both through functions that live in the chain's backend. The developer needs a rule for when the backend should actually execute a request.

In Claude Managed Agents these functions are custom tools, and each request reaches the client as an `agent.custom_tool_use` event. If the session was created with async tools (`async_tools={"type": "enabled"}`, which lets the agent work on while calls run), the event's `evaluated_permission` field decides:

- `allow`: start the tool as soon as the event arrives.
- `deny`: don't run the call.
- `ask`: allow or deny it, and start an allowed tool only when the server echoes the confirmation.

Holding an allowed capacity check until the session goes idle is a mistake here. The session stays `running` while anything else can continue, so `session.status_idle` might never come for that call.